The Bedrock Edition of Anthropic's Prompt Engineering Interactive Tutorial, found in the anthropics/courses GitHub repository, lists four things a learner should be able to do after completing it. The first is to master the basic structure of a good prompt. The second is to recognize common failure modes and learn the '80/20' techniques that address them. Understanding Claude's strengths and weaknesses is the third, and the fourth is building strong prompts from scratch for common use cases.